Months after trying out an assistant setup in a project folder, a freelance translator can't remember how far he got, and he wonders whether he has to work that out himself. The `start` skill (`/start`) in Anthropic's productivity plugin begins with that question. Its first instruction tells Claude to check the working directory for four items:

- `TASKS.md`, the task list
- `CLAUDE.md`, the working memory
- `memory/`, the deep memory directory
- `dashboard.html`, the visual UI

The result of this check steers the later steps. Claude creates a task list or dashboard only where one is missing, and it runs the memory bootstrap, the first-run workflow for learning the user's shorthand, only when `CLAUDE.md` and `memory/` don't exist yet. The translator can therefore run `/start` in the folder and let Claude take the inventory.